For a workshop demo, an instructor wants Claude Code to receive a prepared response to one slow command instead of making the room wait for the real thing.

A Claude Code mod can answer a tool call itself. In a `tool.call` hook, which fires when Claude Code is about to run a tool, she returns an object with a `result` field and doesn't call `next`, the function that would pass the call on to the permission check and the tool. For a built-in tool such as Bash, `result` should have the same shape as that tool's own result, as given in the types for her build of Claude Code.

No permission prompt appears and the tool doesn't run. Whatever she puts in `result` is all Claude learns about what happened, so the prepared answer has to contain everything Claude needs to continue.